**Question-to-property mapping in Common Room's account-research skill**

The Common Room plugin's `account-research` skill maps question types to the properties Claude should request. "Is this company a good fit?" calls for `about`, `employees`, `subIndustry`, `technologies` and `leadScores`. "What signals is this account showing?" calls for `leadScores`, `researchResults`, `surgingTopics`, `recentNews` and `recentJobOpenings`. "Find engineers at this account" uses Contacts with `companyWebsite` `eq` the domain and a `title` filter; for people not in the workspace, it uses `ProspectorContact` with `companyDomain` and `title`.